**Asking Claude why an MCP tool is missing**

If a tool you expected from a Model Context Protocol (MCP) server isn't available in Claude Code, you can put the question to Claude in the session. Claude can answer when the cause is a bad schema, because Claude Code informs it of the dropped tools and the reasons, and the server's log holds the same explanation. Correct the schema on the server, and the tool reappears at the next load of the server's tools. This reporting accompanies Claude Code's exclusion of tools with invalid input schemas.